**A partial tile URL in our Access Transparency log worked earlier and now returns 404. I expected the server to hand me the complete tile instead. Is data missing?**

A `404` there does not by itself mean lost data. In the transparency log (beta), a partial tile is the not-yet-full form addressed with `.p/{width}`. After the tile fills, the Compliance API can answer `404` for that earlier form while the full tile is available.

Recovery is the client's responsibility under the C2SP tlog-tiles specification: when the partial request fails, fetch the full tile at `GET /v1/compliance/transparency_log/tile/{level}/{index}`. Standard tlog-tiles clients include this fallback, and a custom client needs you to implement it.